**Q: Revalidata Contracts is a remote server with OAuth, right? Not a local one?**

Correct. Revalidata Contracts, the contract deadline reader in the Claude plugin marketplace, is described in its listing as a "Remote MCP server with OAuth sign-in." That line settles two points. The MCP server, which supplies the tools an AI agent calls, is remote rather than local, and you sign in to it through OAuth. The server's tools include `prism_review_contract`, `prism_upcoming_deadlines` and `prism_get_account`, and the plugin's marketplace page at claude.com/marketplace/plugins/prism-mcp carries an "Add to Claude" link.